`anthropic.TextBlockParam` values make up the system prompt of a Claude API request in the Anthropic Go SDK. Each one sets a `Text` field, and a slice of them is assigned to `System` in `anthropic.MessageNewParams`, separate from the conversation turns in `Messages`:

```go
message, err := client.Messages.New(context.TODO(), anthropic.MessageNewParams{
	Model:     anthropic.ModelClaudeOpus5_6,
	MaxTokens: 1024,
	System: []anthropic.TextBlockParam{
		{Text: "Be very serious at all times."},
	},
	Messages: messages,
})
```